Replaying a transcript from a different account can cost it its earlier reasoning. A thinking block from Claude Haiku 5.5, Sonnet 5.5+, Opus 5.6, Claude Mythos 5.2 or Claude Fable 5.2 that is sent by another account gets its own label in the Claude Messages API's drop report. With the beta header `thinking-binding-controls-2026-08-01`, the report is the `input_transformations` array, and the entry for that block gives its `reason` as `organization_binding_mismatch`.